Signed commits and tags that can be verified on GitHub against Anthropic's published SSH signing key are available to sessions in a Claude Code self-hosted environment (public beta, Team and Enterprise plans), where cloud sessions run on your own runners. Each signature comes from Anthropic's signing service, reached through a runner-managed shim that uses the credentials of the session itself, and the format is SSH. The runner host must have git 2.34 or newer, otherwise the runner's startup check makes it exit with an error. The runner flag that sets up this signing is `--configure-git`.